**My claude-desktop-buddy screen keeps going dark. Is that normal, could it hide a permission prompt, and how do I properly turn the thing off?**

It is normal. The claude-desktop-buddy screen powers off automatically after 30 seconds of no interaction, and any button press wakes it. The screen is kept on while an approval prompt is up, so the timeout won't hide one.

The Power button is on the left. A short press toggles the screen off, and holding it for about 6 seconds does a hard power off.

Two physical gestures also affect the pet. Shaking the stick makes it dizzy, and laying the stick face-down makes it nap, which refills its energy.